**How long do I get after an MCP feature is deprecated?**

Normally twelve months or more. Each Model Context Protocol (MCP) deprecation proposal specifies a minimum deprecation window: the number of months, at least twelve, that the feature must remain Deprecated. The earliest removal is the first specification revision released as Current on or after that window elapses. Removal then is possible rather than automatic, and a feature may remain Deprecated indefinitely.

The exception to the twelve-month minimum is expedited removal for an active security risk, meaning a vulnerability with a published security advisory or documented in-the-wild exploitation and no in-place mitigation. Shortening requires Core Maintainer approval and must still leave at least ninety days between the feature becoming Deprecated and its earliest removal.